Claude Cowork reached Mercado Libre's finance team first when the company extended Claude to non-engineering teams. According to Anthropic's case study, most of the finance team had adopted it within a month. They used shared skills to generate branded presentations in minutes, work that used to take several people hours a week.